**New here. A method in the Anthropic Java SDK wants a `JsonValue`, and all I have is a plain boolean. Is there a separate factory for each type I need to hunt down?**

One method handles the simple cases. `JsonValue.from(...)` is the most straightforward way to create a `JsonValue`, the SDK's class for a JSON value, and it accepts booleans, numbers, strings and `null`:

```java
import com.anthropic.core.JsonValue;

JsonValue flag = JsonValue.from(true);
JsonValue count = JsonValue.from(42);
JsonValue greeting = JsonValue.from("Hello World!");
JsonValue nothing = JsonValue.from(null);
```

For your boolean, `JsonValue.from(true)` is all that is required. The class is in the `com.anthropic.core` package. The same `from(...)` method also takes Java lists and maps when you need a JSON array or a JSON object.